**A pairing session on client setup**

Priya and Tomas were wiring the Claude API into a Go tool and had reached the line that builds the client.

Tomas began typing a key into the file. Priya stopped him. "Leave it out. Write `anthropic.NewClient()` with no arguments. The Go SDK will look for `ANTHROPIC_API_KEY`, `ANTHROPIC_AUTH_TOKEN`, or the profile you get from `ant auth login`. On our laptops that's the form to prefer, and keys shouldn't be hardcoded."

"Then what is `option.WithAPIKey` for?" he asked.

"For the times you really have to inject one particular key. Otherwise skip it." She wrote both imports and the explicit version so he could see it:

```go
import (
    "github.com/anthropics/anthropic-sdk-go/v2"
    "github.com/anthropics/anthropic-sdk-go/v2/option"
)

client := anthropic.NewClient(
    option.WithAPIKey("your-api-key"),
)
```

"Two import paths," Tomas noticed.

"The first is the `anthropic` package. The second supplies the client options, so you need it whenever you call `option.WithAPIKey` or `option.WithHeader`."

He checked the key they had been given. "This one isn't tied to a single workspace. Does that change anything?"

"Yes. With a key like that, the client says which workspace it means by sending the `anthropic-workspace-id` header." She replaced the earlier line:

```go
client := anthropic.NewClient(option.WithHeader("anthropic-workspace-id", "wrkspc_..."))
```

"Put the real workspace id where `wrkspc_...` is. We aren't passing `option.WithAPIKey` here, so the key itself stays out of the code."